The fto-triage skill in the ip-legal plugin of Anthropic's claude-for-legal repository includes a step that lists the open questions a real freedom-to-operate (FTO) study would resolve. It names five: enforceability, prosecution history, IPR (inter partes review) outcomes, license availability, and the enforcement history of the assignee. The triage records these as open questions for a real FTO study.